**PostgreSQL says my column doesn't exist, but I'm fairly sure it's there. Can upper versus lower case matter once the name is in quotes?**

It can. According to the `sql-queries` skill in Anthropic's Data Analyst plugin (anthropics/knowledge-work-plugins), PostgreSQL is case-sensitive for quoted identifiers. A quoted column name whose capitalization differs from the real name therefore won't match it.

The skill's instruction to Claude for any "column not found" error is to verify the column names against the schema. Two causes are named for that check: typos and case sensitivity. In your case, look up the column's exact name in the table's schema and compare both the spelling and the letter case with what the query contains.